**Custom connectors, mobile apps, and plugins: three routes without Continue with Claude**

Sign-up from your connector (beta) shows its **Continue with Claude** dialog box only on some routes. Claude omits it when a person adds your server as a custom connector, when the person uses Claude for iOS or Claude for Android, and when the person adds a plugin that includes your connector along with others. A plugin is a bundle of connectors and tools, and the dialog box can still turn up later, during the plugin's setup.